The IT manager of a veterinary-clinic chain is about to save a list of permitted network addresses for Claude. So far it holds only the IPv4 address of the appointment server, and she plans to add the clinics and her own phone hotspot afterward.

Saving now risks a lockout. Claude's IP allowlist (beta) is organization-wide, and an address missing from it loses access to the covered endpoints and to the Claude Console. Covered endpoints include those for agents, sessions, and vaults in Claude Managed Agents (beta), where allowlisting works only on the first-party Claude API.

The safe order has two steps. First, gather the public IPv4 and IPv6 addresses or ranges that traffic leaves from, for every network the organization uses. Second, have an organization admin enter all of them before saving. The hotspot deserves caution, because home and mobile addresses can change without notice.